`ANTHROPIC_API_KEY` holds the API key, `ANTHROPIC_AUTH_TOKEN` holds the auth token, and `ANTHROPIC_BASE_URL` holds the base URL for the Anthropic Java SDK. These environment variables are read when a client for the Claude API is configured with `fromEnv()`:

```java
AnthropicClient client = AnthropicOkHttpClient.fromEnv();
```

The first two have no default value, and the base URL defaults to `"https://api.anthropic.com"`. If the matching Java system property is also set (`anthropic.apiKey`, `anthropic.authToken` or `anthropic.baseUrl`), the property takes precedence over the variable.